# Values and their origins: `settings` and `sources` in Claude Tag workspaces

Claude Tag settings can come from more than one settings level, such as a Slack channel, a Slack workspace or the organization's Slack defaults. The beta List Slack Workspaces method of the Claude API (`GET /v1/organizations/claude_tag/slack_workspaces`) therefore describes each workspace with a pair of parallel objects. One gives the values, and the other tells where each value comes from.

Both objects sit inside the workspace entries of the `data` array that a 200 response returns next to its `next_page` cursor. A workspace entry also carries `id`, `type` (`"slack_workspace"`), `created_at`, `updated_at` and `slack.workspace_id`.

The values are in `settings`. A sample workspace, with placeholder strings, looks like this:

```json
"settings": {
  "enabled": true,
  "environment_id": "environment_id",
  "guest_policy": { "type": "allow" },
  "instructions": "instructions",
  "model": "model",
  "reply_mode": { "type": "automatic" }
}
```

Here `enabled` is a boolean, and three members (`environment_id`, `instructions` and `model`) are strings. The remaining two, `guest_policy` and `reply_mode`, are objects identified by a `type`.

The origins are in `sources`, which repeats those six keys. Under each key is a source object that names a settings level, for example `{"type": "slack_channel", "slack_channel_id": "slack_channel_id"}`. Five of the keys hold one source object or null. The exception is `instructions`, which holds an array, because several levels can contribute text; they are listed broadest first, in the order their text is joined.

The `include_inherited` query parameter decides what the pair means. Left out or `false`, `settings` shows what the workspace itself stores. Set to `true`, it shows what applies once the organization's Slack defaults are taken into account, and every member of `sources` names a level.